**Q: What does `resolved to a loopback address` mean in Claude Code? `myapp.test:3000` is already in my allowed list.**

It means the sandbox network proxy, which handles connections from Claude Code's sandboxed Bash commands, refused an allowed hostname that points to your own computer. Listing the hostname alone isn't enough in that case.

Keep the hostname in `sandbox.network.allowedDomains` and add its IP address and port beside it. For your app, the list looks like this:

```json
["myapp.test:3000", "127.0.0.1:3000"]
```

If your organization's managed settings lock this setting, an admin needs to make the change for you.